A school district technician is tired of driving across town to restart frozen classroom handsets. He would also like to register new handsets and reassign them from his laptop. The district runs Zoom Phone, and he asks which OAuth scope, the permission a Zoom app requests, covers the hardware.

Device APIs sit under `phone:write:admin` in the classic scopes reference of the Zoom plugin, part of anthropics/knowledge-work-plugins. "Reboot a desk phone" addresses the frozen handsets. "Add a device", "Update a device" and "Delete a device" handle the inventory, while "Assign an entity to a device" and "Unassign an entity from the device" handle reassignment. The same scope lists APIs to add, update and delete a provision template, and "Delete firmware update rule". His tool should request `phone:write:admin`, described as "View and manage all users' phone information".